**Q: Is there any case where I pay for generated text from two models in one resumed turn? Or is output always deduplicated?**

There is one case to plan for, and it involves refusals. The general rule for Resumable Messages (beta) is that no output counts toward `output_tokens` twice across the requests of a turn. However, if text was refused and another model starts that text again, you pay for the output of both models: what the first one generated and what the second one generated.

The rule about counting once covers `output_tokens` only. Earlier output that the model sees on a resuming request, meaning a request that continues the paused turn, is billed as input on that request.